`claude_chat_created`, `claude_chat_viewed`, `claude_chat_deleted`, `claude_chat_updated`, `claude_chat_settings_updated` and `claude_chat_tags_updated` are Claude Compliance API activity types for Claude.ai chat conversations, returned by `GET /v1/compliance/activities`. `claude_chat_updated` covers metadata such as a chat's name or model. Two further types report failures: `claude_chat_access_failed` means a user was denied access to a conversation, and `claude_chat_deletion_failed` means a request to delete one failed.